Admin distribution is a way to share a customized Claude plugin, a package of skills and connectors tailored to a team. You hand the plugin to your admin, who can add it for the organization. On Enterprise plans, the admin can also give the plugin to one group, so everyone in that department gets the same pre-configured version.